**Decision guide: three tool features in the Anthropic Go SDK, and which client each needs**

Input examples, programmatic tool calling and the MCP Connector answer different needs on the Claude API, and they differ in beta status.

**You want to show sample arguments for a tool you defined.** Use input examples. Set `InputExamples` on the tool's `anthropic.ToolParam`. It is a slice of maps, `[]map[string]any`:

```go
InputExamples: []map[string]any{{"order_id": "A-1001"}},
```

**You want your tool callable from code execution.** Use programmatic tool calling. Fill the string slice `AllowedCallers` on the same struct:

```go
AllowedCallers: []string{"code_execution_20260120"},
```

Your program still answers each call, because a pending call is returned in the response as a `ToolUseBlock`.

Both of these options are plain `ToolParam` fields. They involve no beta header and no beta namespace, and one tool can set both.

**The tools live on an MCP server.** Use the MCP Connector, which is in beta. Call `client.Beta.Messages.New` with `anthropic.BetaMessageNewParams` and include the beta flag:

```go
Betas: []anthropic.AnthropicBeta{anthropic.AnthropicBetaMCPClient2025_11_20},
```

The request lists the server in `MCPServers` and adds a `BetaMCPToolsetParam` for that server to `Tools`. If only some of the server's tools should be available, configure the toolset as an allowlist by disabling the default and enabling tools by name:

```go
DefaultConfig: anthropic.BetaMCPToolDefaultConfigParam{Enabled: anthropic.Bool(false)},
Configs:       map[string]anthropic.BetaMCPToolConfigParam{"search_tickets": {Enabled: anthropic.Bool(true)}},
```